**Python or TypeScript SDK for a self-hosted Claude Managed Agents worker: which has fewer system dependencies?**

Python, and Go is level with it. A self-hosted worker runs the agent's tools on your own machine or container, and the SDK helpers behind it all require `/bin/bash` at exactly that path. They do not look bash up through `PATH`, so a copy installed somewhere else does not satisfy the requirement.

Beyond that, the languages differ:

- **TypeScript** also needs `unzip` and `tar` on `PATH`, plus Node.js 22+.
- **Python and Go** extract archives with their standard libraries, so they don't need those two programs.

Sessions with memory stores add a host requirement: Linux or macOS with a writable `/mnt/memory`.